Two Bedrock setups on the Enterprise Admin Console's Connection page aren't supported by the Claude for Microsoft 365 add-in for Excel, PowerPoint, Word, and Outlook, and each produces its own message when a member signs in. With Bedrock Mantle, the member reads "This add-in can't use your organization's inference provider". With a custom base URL for Bedrock, the text is "This add-in can't use your organization's Bedrock base URL".